**Decision guide: does this request belong to zoom-apps-sdk?**

The partner-built Zoom plugin in Anthropic's knowledge-work-plugins repository contains several skills. The questions below show when its `zoom-apps-sdk` skill applies and which part of the Zoom Apps SDK answers the need.

**Has the approach been chosen yet?** If not, start with `choose-zoom-approach`. The `zoom-apps-sdk` skill, which is marked `user-invocable: false`, is background reference meant for use after that routing step.

**Will the web app run inside Zoom?** The skill covers apps in meetings, webinars, the main client and Zoom Phone. Phrases such as "zoom app", "in-meeting app", "zoom mail", "runningContext" and "zoomSdk" are on its trigger list, as are the troubleshooting terms "domain allowlist" and "blank panel". Runtime constraints are one of the topics it is meant to answer.

**Does the app change how video looks?** That is the Layers API, triggered by "layers api", "immersive mode" or "camera mode". Choose immersive mode for a custom video layout, and choose camera mode for an overlay on a virtual camera.

**Must something be shared?** Ask between whom. When several participants need the same app state, use Collaborate Mode (trigger: "collaborate mode"). When two instances of the app need to exchange messages, such as the main-client instance and the meeting instance, use App Communication.

**Is the question about authorization?** The SDK's In-Client OAuth uses PKCE and skips the browser redirect, and "in-client oauth" is a trigger for this skill. For help with authentication flows, `zoom-apps-sdk` points to the separate zoom-oauth skill.